The **Enterprise Frontier Safeguards** card in the Claude Console is unavailable for an existing workspace on **Legacy ZDR** (Zero Data Retention). To use this beta feature on Claude Platform on AWS, a Legacy ZDR organization adds its bucket, confirms that it passes **Test setup**, and creates a new workspace. During creation it selects the card and chooses the bucket under both storage settings. If the card or bucket can't be selected, or the Claude Console doesn't finish creating the workspace, the Anthropic account team is the contact.